To save clutter, the eval script for a Claude-powered board game rules explainer overwrites each case's transcript on every run. Now one case that passed at the start fails, and the earlier conversation is gone. The Claude API skill's hill-climbing workflow (`/claude-api hillclimb`) keeps a `traces/` directory inside each round's folder (`baseline/`, `v1/`, `v2/`), with one transcript file per rep, meaning per repeated run of a case. These directories are what the analyzer, which studies transcripts and proposes the next change, reads between rounds. Because nothing is overwritten, it can compare the same case and rep across rounds:

```
baseline/traces/case_17_rep0.json
v2/traces/case_17_rep0.json
```

Diffing those two files shows exactly what behavior changed. Traces are written for every case, but the analyzer is handed only those from the train split.